An IP paralegal is handed a dependency list by an engineering lead who says only, "Tell me if these are okay." She isn't told whether the product is a hosted service, a downloadable program, or an internal tool.

The oss-review skill in the ip-legal plugin of Anthropic's claude-for-legal repository has a quality checklist to run before a memo is delivered. Two of its items apply here: the practice profile and any OSS policy were loaded, and the deployment model was established before obligations were classified.

The practice profile is the team's configuration file at `~/.claude/plugins/config/claude-for-legal/ip-legal/CLAUDE.md`; an uploaded OSS policy, if the profile points to one, is the source of truth for accepted, review and banned licenses. The deployment model is SaaS, distributed binary, internal only, or embedded. It has to come first because the same dependency list triggers different obligations depending on it.